**What is a "project" in Claude, and do I have to pay for it?**

*I just made a free Claude account and I see a Projects option. Is that a paid feature? What does it do that a normal chat doesn't?*

You can use it on a free account. Projects are open to all Claude users, and the limit on the free plan is the count: you can create at most five projects.

A project is a self-contained workspace with its own chat history and its own knowledge base. You upload documents and give context there, then have focused chats with Claude inside that workspace. If you're studying for an exam, for example, you could keep your notes and every related conversation together in one project.